The Benevity connector supplies Claude with detailed profiles of nonprofits from Benevity's database. A profile includes the organization's mission statement, descriptions of its programs, and its geographic focus. The connector also provides direct links to the organizations' websites. Users on paid Claude plans (Pro, Max, Ultra, Team, or Enterprise) can have Claude retrieve this information during a conversation.